To learn how organizations test new models against their own day-to-day work, Anthropic looked at six teams drawn from a trading firm, a hedge fund, a consultancy, and three software companies. The companies were Optiver, Rogo, Deloitte, Walleye Capital, Factory, and Box. Their methods for building evals from real work and balancing quality against cost appear in Anthropic's article "How to evaluate new models: four best practices from six teams."